Searching, reading and sending Slack messages from Claude Code is the job of a plugin that Anthropic's `knowledge-work-plugins` GitHub repository keeps among its partner-built entries. It connects Claude Code to Slack and supplies the tools for those three actions. That plugin is simply called the Slack plugin, and its files are found in the directory `partner-built/slack` of the repository.